Reviewing her Team plan's organization settings, Eleni, an Owner at a small design agency, finds a toggle under Projects that is already on. She doesn't remember touching it and isn't sure what it refers to.

The toggle is **Project coordinator**, at **Organization settings > Projects**. It belongs to Projects, a public beta in which a project is one ongoing conversation where Claude coordinates related work and starts a thread for each task. Project coordinator is the name of the role Claude takes in a project.

On a Team plan the setting can be on by default, which accounts for what Eleni found, and she can turn it off. It is the last of three settings that Projects need on Team and Enterprise, after **Cloud sessions** and **Chat and Cowork unified**.